**Worked example: streaming Claude Haiku 5.5 with client-side fallback**

A team streams Claude Haiku 5.5 responses from one TypeScript service and one Python service. Both use client-side fallback, the beta SDK middleware that retries a refused Messages API request on the next listed model. The team wants to know whether a refused stream will be retried.

**Step 1: check the platform.** Claude Haiku 5.5 is supported in beta even on the shortest list, Microsoft Foundry (hosted on Azure), where it appears with Claude Opus 5.5, Opus 5, Sonnet 5.6, and Sonnet 5.5. It is also on the Amazon Bedrock list, next to Claude Fable 5.1, Mythos 5.1, Fable 5, Mythos 5, Opus 5.5, Opus 5, and Sonnet 5.5.

**Step 2: check the language.** Refusals from Claude Haiku 5.5 come without a credit token. As a result, the TypeScript, C#, Java, and Ruby SDKs never retry them in a stream. Python, Go, and PHP do retry, but only when the refusal arrives before any output. The TypeScript service gets no streaming retry, and the Python service gets one only in that early case.

**Step 3: inspect the final message.** Either service can end with an unretried refusal, so both must check the stop reason.

```python
from anthropic import Anthropic, BetaRefusalFallbackMiddleware

client = Anthropic(
    middleware=[BetaRefusalFallbackMiddleware([{"model": "claude-opus-4-8"}])],
)

with client.beta.messages.stream(
    model="claude-haiku-5-5",
    max_tokens=1024,
    messages=[{"role": "user", "content": "How do I prevent buffer overflows in C?"}],
) as stream:
    for text in stream.text_stream:
        print(text, end="", flush=True)
    response = stream.get_final_message()
print("\nServed by", response.model)
```

After `get_final_message()` returns, read the stop reason on `response` before treating the text as an answer.